**Is it risky to resend a single-use code?**

After a timeout, no. A back end implementing Linked billing (beta) often can't tell whether its request reached `auth.claude.com`, and both possibilities are harmless to retry. An attempt that was lost on the way leaves the code usable, so the second try works as long as the code's 5 minutes haven't run out. An attempt that got through has used the code, so the second try alters nothing and the code exchange answers `invalid_grant`.